Crane lifts on a construction site depend on the weather, so a site-planning tool lets Claude request a forecast. The forecast function always needs a place and accepts exactly two spellings for the temperature unit. Anything else makes it fail.

Strict tool use on the Claude API holds the call to that contract. With the Python SDK and `claude-opus-5-6`:

```python
client = anthropic.Anthropic()

response = client.messages.create(
    model="claude-opus-5-6",
    max_tokens=1024,
    messages=[{"role": "user", "content": "What's the weather like in San Francisco?"}],
    tools=[
        {
            "name": "get_weather",
            "description": "Get the current weather in a given location",
            "strict": True,
            "input_schema": {
                "type": "object",
                "properties": {
                    "location": {"type": "string"},
                    "unit": {"type": "string", "enum": ["celsius", "fahrenheit"]},
                },
                "required": ["location"],
                "additionalProperties": False,
            },
        }
    ],
)
print(response.content)
```

`"strict": True` enables strict mode. `required` makes `location` mandatory, `unit` stays optional, and `enum` limits `unit` to two values. When the stop reason is `tool_use`, the call's `input` strictly follows this schema.